**Q: What do I need set up before trying Anthropic's Email Agent Demo? I don't use Bun.**

Bun is optional, because Node.js 18 or later works as the alternative. The Email Agent Demo, Anthropic's sample email client built on Claude and the Claude Code SDK, has three prerequisites:

1. A JavaScript runtime: either Bun (bun.sh) or Node.js 18+.
2. An Anthropic API key, which you can get at console.anthropic.com.
3. An email account with IMAP access enabled. IMAP is the mail protocol that the demo's connection settings use to reach your mailbox.

Prepare these on your personal machine. The demo is meant for local development only: it stores email credentials in plain text environment variables and should not be deployed to production.